A 400 error appeared the moment a camera-gear comparison site combined two things: passage references on its retrieved spec snippets, and a strict schema for the reply. Each had worked separately.

In the Claude API, citations and structured outputs are incompatible. The API rejects a request with a 400 when citations are enabled on any user-provided document, whether a `document` block or a `search_result` block, and the request also includes `output_config.format`. The deprecated `output_format` parameter triggers the same error, so switching to it does not help. The reason is structural: citation blocks have to be interleaved with text output, and the strict JSON schema constraints of structured outputs leave no room for that. The site must use one feature per request. To keep citations, remove the format parameter, prompt Claude for one line per field, and parse those lines in code.